Farid follows a Bundesliga club and cricket, and his father watches golf every weekend. Farid assumes an AI assistant will only know American team sports, so he has never asked Claude about either.

Claude's sports lookups reach further than that. For international soccer, it can look up data for the English Premier League, La Liga, Serie A, Bundesliga, Ligue 1 and the Champions League. It also covers tennis, golf, NASCAR, cricket and MMA.

Farid can ask for the Bundesliga table, his club's latest result or its upcoming games. His father's questions come with one exception: detailed game stats are not available for golf, and the same is true of NASCAR, although Claude can still look up data for both sports. Whatever the league or sport, Claude presents sports data as text on all platforms.